**Comparing three components of Employment Legal: hiring, handbooks and leave**

According to its Claude marketplace listing, the Employment Legal plugin checks hires and terminations for jurisdiction-specific risk flags, applies the controlling state test to classify workers, runs internal investigations, tracks leave deadlines before they are missed, and drafts policies with state supplements where the law differs. Three of its components can be compared by what they examine and what they cover.

| Component | Type | What it examines | What it covers or flags |
|---|---|---|---|
| `hiring-review` | Skill | An offer letter and any restrictive covenants | A jurisdiction check, with rules such as covenant enforceability, pay transparency, salary-history limits and exemption criteria |
| `handbook-updates` | Skill | A proposed handbook change, diffed (compared) against the current version | Ripple effects and state supplement impacts |
| `leave-tracker` | Weekly agent | Open employee leaves with hard legal deadlines | Decision-point alerts |

The two skills each work on a document that needs review. For `hiring-review`, that document is the offer letter, along with any covenants. For `handbook-updates`, it is the proposed edit, and requests such as "handbook change", "update the handbook" or "add this to the handbook" are the listed cues for using it.

By contrast, `leave-tracker` monitors on a weekly basis. The leaves it watches include those under the Family and Medical Leave Act (FMLA), state equivalents such as CA CFRA (California Family Rights Act) and NY PFL (New York Paid Family Leave), the Uniformed Services Employment and Reemployment Rights Act (USERRA), and leave as accommodation under the Americans with Disabilities Act (ADA).